A math-tutoring app gets both trivial arithmetic and multi-step proofs. Its developer wrote a keyword heuristic that guesses how hard each question is and how much reasoning to request, and it guesses wrong often.

Adaptive thinking on the Claude API does this job inside the model. With it, the model decides how much to think, and the developer steers that decision through the effort parameter.

Adaptive thinking is always on for Claude Fable 5.2, Claude Opus 5.6 and Claude Sonnet 5.6, so a tutor on any of them has it already. Claude Haiku 5.5 supports adaptive thinking as well, but it is not marked always on.

If the app runs on `claude-sonnet-5-6`, the developer can drop the heuristic and let Claude Sonnet 5.6 judge each question. Its default effort is `medium`, and setting effort explicitly selects another level.